**Exercise: write the `ant` command for each Claude Admin API path**

The `ant` CLI exposes the Admin API under `ant beta:organization`. Two spelling rules cover most commands: nested resources are joined with colons (as in `:workspaces:members`), and a name that has an underscore in the Python SDK takes a hyphen instead (`api_keys` becomes `:api-keys`). Write the listing command for each path, and mark the ones that an API key cannot run.

1. `/v1/organizations/rate_limits`
2. `/v1/organizations/workspaces/{id}/rate_limits`
3. `/v1/organizations/service_accounts`
4. `/v1/organizations/federation_issuers`
5. `/v1/organizations/federation_rules`
6. `/v1/organizations/analytics/usage`
7. `/v1/organizations/analytics/cost`

**Answers**

```bash
ant beta:organization:rate-limits list              # 1
ant beta:organization:workspaces:rate-limits list   # 2
ant beta:organization:service-accounts list         # 3
ant beta:organization:federation:issuers list       # 4
ant beta:organization:federation:rules list         # 5
ant beta:organization:analytics:usage list          # 6
ant beta:organization:analytics:cost list           # 7
```

Items 1 and 2 are the two levels of rate limit reporting. The first reads limits for the entire organization, and the second reads them for a single workspace.

Items 4 and 5 are the trap. The REST path has an underscore, yet the command has a colon, because the CLI follows the SDK's nesting (`.federation.issuers`, `.federation.rules`) rather than the path.

Items 3, 4 and 5 are the ones to mark. They manage service accounts and workload identity federation, each also takes `create` and `archive`, and they run only with an `org:admin` OAuth token.

Items 6 and 7 belong to usage and cost analytics, which is in beta. Usage and cost are separate lists, so a report that shows both runs both commands.